**Comparison: Hebbia's two uses of Claude**

Hebbia, an AI platform for knowledge work, puts Claude to use in two ways, according to its Claude customer case study. It offers Claude to customers as a model choice, and it uses Claude internally to power core platform features.

| | Claude as a customer choice | Claude inside the platform |
|---|---|---|
| Who decides | The Hebbia user | Hebbia |
| Typical job | Analyzing technical documents, credit agreements or legal documents | Meta-prompting |
| Output | Detailed, descriptive answers | Prompts suited to a type of analysis task |
| Model named | Claude | Claude Sonnet, with no version number given |

**The customer side.** Hebbia Product Manager Divya Mehta said: "Users choose Claude for analysis over technical documents, credit agreements, or legal documents, especially when asking nuanced questions requiring detailed and descriptive answers."

**The internal side.** Meta-prompting is the practice of creating prompts that generate other prompts. It lets Hebbia automatically produce optimal prompts for different kinds of analysis, and the case study calls it a cornerstone of the company's approach. "All of our meta-prompting in Hebbia is done using Sonnet," Mehta explained. Hebbia's prompt generator is one instance of the technique, and Hebbia described it as "largely inspired by the Anthropic prompt generator."

**How the sides differ for a user.** Picking Claude for an analysis is a visible decision that the customer makes. Meta-prompting takes a task away instead: because Hebbia generates the prompts, users do not have to master prompt engineering themselves.